**New to building agents on the Claude API. When is it worth setting up progress updates?**

Progress updates are short notes that Claude writes between tool calls for whoever is watching the agent. Three situations call for them:

* Your agent interface goes quiet during long runs of tool calls.
* You want a status line for each step while keeping reasoning off the screen.
* You switched models, and the notes between tool calls stopped showing as text.

In any of these cases, set `thinking.display` to `"updates"` on the Messages API, send the `thinking-display-updates-2026-08-18` beta, and display the thinking blocks that contain text. The setting is in beta and works on supported models, including Claude Opus 5.6 and Claude Sonnet 5.6.